**Which domains has the parent organization verified?**

Domain verification is reported at the level of the parent organization, so asking about any organization under one parent yields the same answer. The Compliance API exposes that list in its effective organization settings response (GET `/v1/compliance/organizations/{organization_id}/settings`) as the setting named `verified_domains`. If it is missing from a response, check the API key: the setting goes only to keys that are not restricted to a single organization, because it describes the whole parent organization.